**A notice when running `claude project purge`**

A user or script that runs `claude project purge` on Claude Code 2.1.288 gets a printed notice, while the command goes on working. The notice dates from October 2, 2026, when that version shortened the command's name by dropping the word `project`. The new name introduced in that release was `claude purge`.